**Worked Example: Moving from Eppo to Confidence with the Claude Code Plugin**

Consider a team that manages its feature flags in Eppo, uses BigQuery as its data warehouse and has decided to adopt Spotify Confidence. The team uses the Confidence plugin for Claude Code throughout.

*Account setup.* Because the Confidence account is new, the team starts the plugin's guided onboarding and follows the setup wizard:

```
/confidence:onboard-confidence
```

Onboarding covers user invitations, SDK client setup and data warehouse configuration. BigQuery is one of four warehouses that it handles, alongside Snowflake, Databricks and Redshift.

*Migration.* Eppo is among the four platforms with a dedicated migration skill in the plugin, the others being PostHog, Statsig and Optimizely. The Eppo migration, like each of the others, has three steps: the flags are planned first, the code changes are planned second, and execution comes last. This order gives the team a chance to review each step before it commits.

*Ongoing flag work.* With the flags in Confidence, the team turns to the plugin's flag tools, which reach the Confidence platform through MCP (Model Context Protocol) servers. These tools can create a flag, list flags, update or target a flag, resolve flag values, and archive a flag.